The `## Dashboards` line on the Open work page holds a live dashboard's URL in the Claude for Manufacturing plugin. A skill writes it when the dashboard is first created, and replaces it if a run has to create a new dashboard, using:

```
put --block "Dashboards" --entry "<title>"
```

This leaves every other line and block unchanged. If the page cannot be written in that session, the skill reports the URL and says *"The link was not saved to your Open work page: [reason]."* The title lookup will still find the dashboard next time.